**Briefing: checking an analysis before it is shared, with the Data Analyst plugin**

**Context.** The Data Analyst plugin (`data`) in anthropics/knowledge-work-plugins is meant to make Claude a data analyst collaborator. Its README names five kinds of help: exploring datasets, writing optimized SQL, building visualizations, creating interactive dashboards, and validating analyses before sharing them with stakeholders. This briefing concerns the last of the five.

**The command.** The slash command `/validate` performs QA (quality assurance) on an analysis before sharing, with checks on methodology, accuracy and bias. It sits alongside two commands that produce visual output: `/create-viz`, which creates publication-quality visualizations with Python, and `/build-dashboard`, which builds interactive HTML dashboards with filters and charts.

**The illustration.** The README shows this example workflow:

```
You: /validate [shares analysis document]

Claude: [Reviews methodology] → [Checks for survivorship bias in churn analysis]
       → [Verifies aggregation logic] → [Flags: "Denominator excludes trial users
          which could overstate conversion rate by ~5pp"]
       → [Confidence: "Ready to share with noted caveat"]
```

**Reading the steps.** The user shares an analysis document. Claude first reviews the methodology, then checks the churn analysis for survivorship bias, and then verifies the aggregation logic. Next it flags a problem with a denominator, because leaving out trial users could overstate the conversion rate by about five percentage points. The workflow ends with a confidence verdict on whether the analysis is ready to share, which in this case is "Ready to share with noted caveat". The ~5pp figure belongs to the illustration and is not a measured result.